Which savings are worth chasing on the Claude API follows from the shape of the workload, not from the list of levers that exist. That shape is set by the functions that assemble each request. A team with measured numbers from the Usage and Cost Analytics API still opens those functions, since some structural facts never appear in a report. A team without a credential, or with traffic on a cloud platform outside the reports' coverage, relies on them instead of measurements. Both teams are estimating the cost profile from the request-building code.